A successful final result closes out a background call in an async tool loop on the Claude Messages API. It is a `tool_result` block that reuses the original call's `tool_use_id` and holds the tool's output in `content`. Anthropic's Python tutorial example leaves the `status` field off this block. Here `future` is the finished `concurrent.futures` future for the call:

```python
{
    "type": "tool_result",
    "tool_use_id": tool_use_id,
    "content": future.result(),
}
```